`disableNonessentialServices` turned off the site icons that Claude Desktop v20.10192.0 (2026-12-29) added to web search results and sources in third-party (3P) deployments. The app got each icon from Google by the site's main domain. The setting was broader than icons: it also turned off connectors' widgets and other services.